**Worked example: a lead redirects a helper mid-task**

This walk-through follows one possible run of the Python agent team in the Claude Cookbook's multi-agent latency notebook, built on the Messages API.

`run_team` is called with `latency_pressure=True`. It creates a single `Hub` (inboxes and log) and a single `TeamClock` shared by all agents; the clock is visible because pressure or a budget is set. A progress line prints every `PROGRESS_EVERY` seconds.

The lead's system prompt tells it to break the task down and delegate independent parts, up to `MAX_HELPERS` helpers. Suppose it calls `create_subagents` with two briefs, then `wait_for_message`. That tool blocks for up to 90 seconds. If nothing comes, it returns "no messages yet (waited 90s)".

Meanwhile `helper1` issues three tool calls in one turn. They run concurrently through `asyncio.gather`, and each yields a block of this shape:

```python
{"type": "tool_result", "tool_use_id": block.id, "content": out}
```

Any messages waiting in `helper1`'s inbox are appended to the content of the last of the three results.

The lead now redirects `helper2` with `send_message`. The tool's reply names who received the message and lists any recipient that was not running. The message lands while `helper2` is composing its answer. When that response ends with `end_turn`, the loop drains the inbox, finds the redirect, adds it as a new user message and continues, so the instruction is handled.

Each helper's prompt asks for the answer first and then the key evidence. When a helper finishes, that text is posted to the lead's inbox automatically under "(final report)". The lead checks the reports and writes a short final answer that states the result on its first line. `run_team` returns it with the wall-clock seconds, per-agent tool-call counts and the full log.